A junior buyer sees a record saying that a vendor caused last week's bearing failures. Nobody has signed off on it, but she assumes that the record's being there is permission to start asking other vendors for prices.

The `supplier-escape-to-alternate-source` chain in the Claude for Manufacturing plugin rejects that assumption. The record is the supplier-caused flag, raised by `root-cause-capa`, and it carries its own `approval_state`. The `supplier-quote-request` skill is told to check the gate rather than assume that the flag's existence implies approval. When the flag is unapproved, it is reported as a finding that needs an owner, and it is not acted on. The check enforces Gate 1 of the chain, which requires a named human owner for a supplier-caused determination, since it is a commercially significant claim about a named vendor. Her next move is to find that owner.